A last-minute shopper who has installed nothing and changed no settings can still start on gift ideas right away, because brainstorming presents with Claude has no prerequisites. A plain description of the recipients is enough to begin. Extras can come later if they are wanted: web search for finding real products and checking nearby stock, and the Apple Notes and iMessage extensions in Claude for Desktop on a Mac for digging up hints from notes and texts. None of these is mandatory.